The `tools` array for a small, fixed tool set should be built in full before the first Claude API request when the model uses preserved thinking, as Claude Fable 5.2 does. Preserved thinking checks each `thinking` block against the tools and messages that preceded it. Tools that may not be ready get `defer_loading: true`, while at least one tool stays non-deferred. The application stores the array exactly as it was sent and replays that stored copy on every later request of the conversation.